A user who has just connected Steadybit, or who asks what can be done with it, needs an introduction. So does one who asks to set it up, try it or get started with it. The Steadybit plugin in the Claude marketplace has a component meant for these moments, and its listing says that the component finds out where the user stands. It is called get-started.